`str_replace` and `insert`, the two text-editing commands of the Claude API memory tool, operate on files only. `str_replace` swaps text inside a file, and `insert` adds text after a given line. If either arrives with a `path` that points to a directory, the client-side handler in your application should answer with a "file does not exist" error, even though the directory itself is present in storage.